**Declaring resources and running them: two stages in Claude Managed Agents**

Work with Claude Managed Agents through the `ant` command-line tool falls into a declaration stage and an execution stage. Declaration belongs to `ant apply`, which needs CLI version 1.30.0 or later. It reads files from a repository and creates or updates the matching Claude API resources, which can be agents, environments, skills, memory stores, deployments or vaults. An agent can be a Markdown file whose frontmatter carries the configuration and whose body is the system prompt:

```markdown
---
name: Summarizer
model: claude-opus-5-6
---

You are a helpful assistant that writes concise summaries.
```

Saved as `agents/summarizer.md`, this file is recognized as an agent because of its directory. The command `ant apply agents/summarizer.md` displays a plan, which lists what would be created or updated, and asks for approval in an interactive terminal. It then records the new resource's ID in a lockfile named `claude-lock.json`. Committing that lockfile is what lets later runs update the same agent rather than create another.

Execution comes next. To run an agent that `ant apply` created or updated, a developer starts a Managed Agents session. Sessions can be started from the `ant` CLI itself or from application code that uses an SDK, so a person experimenting in a shell and a service written against an SDK can both run the agent that the file declares.

Scheduled deployments span both stages. They are among the resources that `ant apply` manages from files, so their definitions pass through the same review as code. They also have an operational side: each one has a run history, and it can be paused.